**Where the result sits in an Asana API response**

Code that parses an Asana API response should look in `.data` for the result or in `.errors` for a failure, not at the top level of the JSON. A failed call has the form `{"errors": [{"message","help","phrase"}]}` and contains no `data`. A successful read comes back as `{"data": ...}`, while a write wraps its input as `{"data": {...}}` and receives its result under that same key. The asana-api skill in Anthropic's claude-tag-plugins repository calls this convention the `data` envelope.